Up to 128K tokens of text can come back from a synchronous Messages API call, and the context window is 1M tokens, when the model is Claude Opus 5.6. Images may go into the request alongside text, but the output is text. On recency, the date to remember is October 2026, which marks where training data for `claude-opus-5-6` ends and how far its knowledge is most extensive and reliable (the reliable knowledge cutoff).